**Is there an order of preference for handling state in MCP's stateless design, or is it all-or-nothing?**

There is a ranking. SEP-2575, created on 2025-06-18, set out three design principles for the Model Context Protocol (MCP), in order of preference:

1. Prioritize statelessness: make each request self-contained whenever possible.
2. Prefer state references: when a fully stateless exchange is not practical, pass references to state in every request.
3. Treat statefulness as a last resort: accept stateful logic and long-lived streaming connections only when nothing simpler solves a critical use case.

These principles guided the proposal's "pay as you go" model, in which protocol complexity is taken on only where it is needed.